**Q: Are deleting and archiving an environment just two names for one call in the Anthropic TypeScript SDK?**

They are separate beta methods, with different HTTP requests and different return types:

```ts
client.beta.environments.delete(environmentID, { ...params })
// BetaEnvironmentDeleteResponse
client.beta.environments.archive(environmentID, { ...params })
// BetaEnvironment
```

With `delete`, the SDK calls DELETE /v1/environments/{environment_id} and returns a `BetaEnvironmentDeleteResponse`. With `archive`, it calls POST /v1/environments/{environment_id}/archive and returns a `BetaEnvironment`, the same type you get from creating, retrieving or updating an environment. The arguments match in both cases: the environment's ID first, then a params object. If you swap one method for the other in existing code, change the type annotation on the result too.